**Sort order of List Service Accounts**

The List Service Accounts endpoint of the Claude API, `GET /v1/organizations/service_accounts` in the beta organization API, sorts its results by creation time with the newest first. The most recently created service account in the results is the first item of the `data` array, and older accounts follow it. Each service account object in the documented response includes a `created_at` timestamp.